Tavily's listing in the Claude marketplace says the connector, which gives Claude real-time web access, has security built in. It names two protections: PII redaction, where PII means personally identifiable information, and prompt injection protection. In the listing's wording, users can "ship with security built in with PII redaction and prompt injection protection."